**Q:** How do the agent and environment get created in the claude-quickstarts self-hosted sandbox demos? And can I preview what will happen before anything is made?

**A:** Run `ant apply` from the demo's own directory. It creates Managed Agents resources from `agents/*.md`, `environments/*.yaml` and `memory_stores/*.yaml`, then records their IDs in `./claude-lock.json`.

```
ant apply --dry-run .
ant apply --yes .
```

The first command shows the plan. The second creates the resources. The command normally shows a confirmation prompt, and the `CLAUDE.md` runbook has Claude pass `--yes` because Claude has no terminal in which to answer it. Avoid the top-level `self-hosted-sandboxes/` directory, from which `ant apply` should never be run.